A check missing on two endpoints yields two distinct findings if each endpoint needs its own fix, whereas an absent global protection such as an auth check, reported once per endpoint, is a single finding. Also kept separate are different vulnerability classes in one file, different variables flowing to different sinks, and two unrelated bugs within a helper. Also merged are rewordings of one root cause, one vulnerability seen at several call sites, and a cause flagged alongside its consequence in one path. Anthropic lists these deduplication rules in its May 2026 guide "Using LLMs to secure source code."